An archived workspace can't become a new entry on a telemetry destination's workspace list in the Claude API. Two conditions together block the addition: the workspace is archived, and it does not yet appear on that list. The limit applies to Add a Telemetry Destination Workspace, the beta call `POST /v1/organizations/telemetry_destinations/{destination_id}/workspaces/{workspace_id}` that adds one workspace to a destination.